**Q: We use Bedrock's Mantle endpoint rather than the Invoke API, and a gateway in front of it signs our requests. How should we set up the commerce-agents Agent SDK runtimes?**

Set `CLAUDE_CODE_USE_MANTLE=1` in `options.env`; that is the required variable for AWS Bedrock's Mantle endpoint. Model ids on Mantle are `anthropic.` ids, unlike the inference-profile ids used with the Invoke API. Credentials come from the AWS standard chain. Two variables are optional: `ANTHROPIC_BEDROCK_MANTLE_BASE_URL` and `CLAUDE_CODE_SKIP_MANTLE_AUTH`. The second fits your case, since the commerce-agents deployment guide says to set it to `1` when a gateway signs the requests.

```python
options.env.update({"CLAUDE_CODE_USE_MANTLE": "1", "CLAUDE_CODE_SKIP_MANTLE_AUTH": "1"})
```